How Asana, Cursor, GitHub, Replit, Vercel, and customers like them are designing production-ready agents was one subject of a set of Anthropic conference talks; a behind-the-scenes look at building Claude with Anthropic teams was another. For people who missed the event, the keynotes and breakout sessions were made available as recordings on YouTube. They came from Code w/ Claude SF 2026.